Which string and which endpoint? A developer wiring a ski-resort staffing planner into the company's Amazon Bedrock setup has to fill in both fields for Claude Fable 5.2, and his shared client library defaults to the Claude API name `claude-fable-5-2`.

On Amazon Bedrock, the model is identified by an inference profile ID instead. For Claude Fable 5.2, an example is `global.anthropic.claude-fable-5-2`. For Claude Mythos 5.2, an example is `global.anthropic.claude-mythos-5-2`. Both models are served on the `bedrock-runtime` endpoint and on no other Bedrock endpoint. He overrides the library's default with the inference profile ID and confirms that requests target `bedrock-runtime`. The Claude Mythos 5.2 profile is relevant only to organizations verified through Anthropic's verification programs; his planner uses the Claude Fable 5.2 one.